The timing of `deployment.archived`, a beta webhook in Claude Managed Agents, depends on how the deployment's agent was removed. Archiving the agent archives the deployment and triggers the event, as does archiving the deployment directly. If the agent is deleted, a scheduled deployment is archived at its next scheduled run, and a deployment without a schedule is not archived automatically.